The HubSpot note in the ticket-deflector skill's refund-denial example, from Anthropic's Small Business plugin, is logged on the customer's contact and opens with the label "Ticket Deflector" and the date, 2026-07-27 in the sample. It records the transaction and amount (PP-5512-XXXX, USD 329), the decline and its reason, the alternative offered, what is awaited from the customer, and any commitment the owner made. A one-line report then tells the owner that the reply was sent, the refund was declined and why, what was offered instead, and that the note was logged.